**The Four Capabilities of the Claude Android App, Compared**

When Anthropic announced the Claude Android app on July 16, 2024, it said the app works just like Claude on iOS and the web. It then listed four things that Android users get as a result. The table sets them side by side.

| Capability | What Anthropic says it does | Details or examples Anthropic gave |
|---|---|---|
| Multi-platform support | Lets users pick up and continue conversations with Claude | Works across the web, iOS and Android apps |
| Vision capabilities | Provides real-time image analysis | Users take new pictures or upload files |
| Multilingual processing | Provides real-time language translation | Helps users communicate or translate aspects of the world around them |
| Advanced reasoning | Helps users tackle complex problems | Analyzing contracts while traveling; conducting market research to prepare for a meeting |

The four differ in what they address. Multi-platform support is about continuity, since it lets one conversation be continued from the web, iOS or Android app. Vision capabilities concern images, whether freshly photographed or uploaded as files. Multilingual processing deals with language. Advanced reasoning concerns the difficulty of the problem, and both of Anthropic's examples for it are work tasks: reviewing a contract on a trip and researching a market before a meeting.

Anthropic used the term "real-time" for two of the four, namely image analysis and language translation.